Skills and plugins install with no security scan in some Claude Enterprise organizations, and the scanning setting can't be enabled there. Members of those organizations also have no way to rate a response with thumbs up or thumbs down, and they can share an artifact with colleagues inside the organization but can't make it public. These are the organizations that have set up customer-managed encryption keys (CMEK).